A developer building a DevOps assistant in Go wants to give Claude a bash tool. The request's `Tools` list has to hold different kinds of tools, and she goes looking for an interface to implement.

The Anthropic Go SDK models such either-or values as request unions. A union is a struct with one field per variant, each prefixed with `Of`. Only one field can be non-zero, and that field is the one serialized into the Claude API request. For tools the union is `anthropic.ToolUnionParam`:

```go
params := anthropic.MessageNewParams{
	Model:     anthropic.ModelClaudeOpus5_6,
	MaxTokens: 1024,
	Messages: []anthropic.MessageParam{
		anthropic.NewUserMessage(anthropic.NewTextBlock("hello")),
	},
	Tools: []anthropic.ToolUnionParam{{
		OfBashTool20250124: &anthropic.ToolBash20250124Param{
			Type: "bash_20250124",
			Name: "bash",
		},
	}},
}
```

A second tool gets its own `ToolUnionParam` element in the slice, for example one with `OfTool` set, because a single union value can't carry two variants.